**I'm mocking up a status bar and need realistic copy. What does one of Claude's progress updates actually say?**

Take a debugging session on the Claude Messages API with a supported model such as `claude-opus-5-5`. The user asks why logins fail after an hour. Claude calls a `read_file` tool on `auth.py`, and the result says that tokens last 3,600 seconds. Claude then writes a progress update: tokens in auth.py last an hour, and it is checking whether session.py refreshes them. The `read_file` call on session.py follows.

The note has the two usual parts, a finding and a next step, and it's written for the person watching. To receive that text, set `thinking.display` to `"updates"` and send the `thinking-display-updates-2026-08-18` beta, because the setting is in beta.